**Q: Recurring runs in Claude Managed Agents. What's the feature called?**

Scheduled deployments. They are the Claude Managed Agents feature for scheduled execution: recurring agent runs on a cron schedule, meaning a repeating timetable such as every night or the first day of each month.

A monthly job that gathers changelog entries and drafts a summary is the kind of workload that fits. Scheduled execution is one of the needs Claude Managed Agents is best suited to, along with long-running tasks and stateful sessions. The product is in beta, with beta header `managed-agents-2026-04-01`. On Amazon Bedrock, Claude Platform on AWS and Claude Models on Google Cloud (Anthropic managed), some features and session behavior differ from the Claude API.